Standard scVI remains the recommended model for several integration scenarios in the sysVI reference of the scvi-tools skill in Anthropic's bio-research plugin. It is the choice, over its extension sysVI (System Variational Inference), for different samples produced with the same technology. It is usually the choice for 10x v2 versus 10x v3 data. For datasets with different sequencing depths, the recommendation is scVI with covariates.